An Anthropic federation rule that checks the caller's client ID through `azp` will deny every Microsoft Entra v1.0 token presented in a Claude API Workload Identity Federation exchange. The cause is the claim name: v1.0 tokens do not include `azp`, and a rule cannot pass on a claim the token lacks. Entra puts the client ID under one name or the other, never both in the same token. In v1.0 tokens, the name to look for is `appid`.